A platform engineer preparing a locked-down Linux image found that `claude` printed an error about a path under `/tmp` and quit before any session began.

On macOS and Linux, Claude Code creates a private temp directory at startup. It is named `claude-<uid>`, for example `claude-501`, and it goes under the system temp directory unless the `CLAUDE_CODE_TMPDIR` environment variable overrides the location. Two things stop the launch: the directory can't be created, or an entry already at that path fails Claude Code's safety checks. In either case Claude Code prints the failure to stderr and exits with code 1 instead of starting the session.

The engineer pointed the variable at a directory he controls and launched again:

```bash
export CLAUDE_CODE_TMPDIR="$HOME/scratch"
claude
```